A developer at a language school is building a Windows desktop app for online lessons. Teachers often have a laptop webcam and a plugged-in headset, so she wants a settings screen that lists the hardware they can pick.

The Zoom Video SDK Windows API reference, part of the partner-built Zoom plugin in Anthropic's knowledge-work-plugins GitHub repository, lists four device classes. `IZoomVideoSDKCameraDevice` is a camera, `IZoomVideoSDKMicDevice` is a microphone, `IZoomVideoSDKSpeakerDevice` is a speaker, and `IVirtualBackgroundItem` is a virtual background item.

She reaches cameras and microphones through the helpers on the main `IZoomVideoSDK` object. The video helper's `getCameraList()` returns a vector of `IZoomVideoSDKCameraDevice*`, and the audio helper's `getMicList()` returns a vector of `IZoomVideoSDKMicDevice*`.

```cpp
IVideoSDKVector<IZoomVideoSDKCameraDevice*>* cameras = sdk->getVideoHelper()->getCameraList();
IVideoSDKVector<IZoomVideoSDKMicDevice*>* mics = sdk->getAudioHelper()->getMicList();
```